A birdwatching log written in Ruby chats with users about sightings and pulls the species, count, and location out of replies from `claude-sonnet-5` with regular expressions. The developer wants parsed objects instead, and later hopes to switch to a weekly-summary shape in the same chat.

The app uses the SDK helper for message threads, the beta feature that keeps a conversation on the server between turns. Structured output works with it when the format is given at helper creation. In Ruby, pass `output_config: {format: MyModel}` to `thread(...)`, where `MyModel` describes the sighting, and read the result from each reply:

```ruby
sighting = reply.parsed_output
```

Python and TypeScript also set the format when creating the helper, then call `thread.parse(...)` for the parsed result. No later turn can change the format, so the weekly summary can't be switched on partway through that thread.